"What cap do we offer" and "what cap do we accept from vendors" are one playbook question voiced for two sides. The first suits a sales-side playbook, about terms the company puts on its own paper; the second suits purchasing-side, about terms it takes from counterparties. Claude is instructed to use only the voice of the side picked in Part 1 throughout Part 2, never mixing them, by the cold-start-interview skill of the commercial-legal plugin in Anthropic's claude-for-legal repository.